**Why does the drop statement show up twice in our test steps?**

*Our Kubernetes procedure for testing self-hosted Claude Managed Agents backups lists `DROP DATABASE <database>_restored;` in two places. Copy-paste mistake?*

Both belong there. `<database>_restored` is the second database that the backup is loaded into for the test, and it gets dropped on two occasions.

The first is error recovery. When the load fails, fix the cause, drop the database, create it again with `CREATE DATABASE <database>_restored OWNER <role>;`, and repeat the load.

The second is final cleanup. Once the test is done, the database administrator deletes it:

```sql
DROP DATABASE <database>_restored;
```

A test that loads cleanly on the first try runs the statement only once, at the end.